Profile deletion on the Claude API ends any enforcement actions (restrictions or bans) that are open on that user profile, and no `user_profile.enforcement_action_resolved` event accompanies the ending. Afterward, retrieving the profile with `GET /v1/user_profiles/{id}` returns a `404`. The event type belongs to the organization webhooks beta, where delivery of user profile events isn't live and Anthropic doesn't send them.